**Q: How does the reg-feed-watcher skill decide which regulatory items matter?**

The reg-feed-watcher skill, part of the regulatory-legal plugin in Anthropic's claude-for-legal GitHub repository, gives every item it pulls a materiality tier in Step 2 (Classify). The tier comes from matching the item against the threshold you set in `~/.claude/plugins/config/claude-for-legal/regulatory-legal/CLAUDE.md`. Item type supplies the usual starting point. A final rule is usually "always material". A proposed rule, also called an NPRM, is usually "review-worthy", and its comment deadline is always logged. Guidance is review-worthy as well. A speech, blog post or statement lands in FYI or is skipped, depending on what your threshold says.